**Why part of an argument disappeared**

A developer runs `/mcp__rooms__book_team_meeting next Monday` in Claude Code, and the resulting request asks for a room on "next". No warning appeared, but `Monday` never reached the MCP prompt, the saved message on the MCP server. Claude Code had cut the input at the space, as it does at every space in what follows a prompt, and handed over just the first word. A value with a space in it has to be wrapped in quotes.